**When two one-ways beat a return**

Two separate one-way fares sometimes beat a return fare, and a city may have more than one airport to fly from or into. A flight search that accounts for both cases looks at split tickets and at every airport in the departure and arrival cities. LetsFG, a plugin in the Claude marketplace, says this is the second step of its flight search.